The wage-hour-qa skill, in the employment-legal plugin of Anthropic's anthropics/claude-for-legal repository, gives Claude a short sequence to follow. Claude first loads the jurisdictional footprint, the record of the states and countries where the organization has employees, from this file:

```
~/.claude/plugins/config/claude-for-legal/employment-legal/CLAUDE.md
```

It is then told to identify which jurisdiction the question is about and answer under that jurisdiction's rule, with citations. The answer should carry a flag if the question is a close call or the law is shifting.